**Support reply: "Which AWS list matches my models?"**

> We run Claude Fable 5.2, Claude Mythos 5 and Claude Haiku 5.5 through the Messages API. Does one AWS platform list classifier refusals for all three?

No single one does. A classifier refusal is a normal response with `stop_reason` set to `refusal`, produced when a safety check declines a request, and each of the three AWS platforms names its own models for it.

Start with Amazon Bedrock (bedrock-runtime), which has the longest AWS list. Its status is Available, and it covers Claude Fable 5.2, 5.1 and 5, Claude Mythos 5.2 and 5.1, Claude Opus 5.6, 5.5 and 5, Claude Sonnet 5.6 and 5.5, and Claude Haiku 5.5. Two of your three models are there, and Claude Mythos 5 is not.

Claude Platform on AWS does not close the gap. Remove Claude Mythos 5.2 and Claude Mythos 5.1 from the bedrock-runtime list and you have its nine models exactly.

Among the AWS platforms, Claude Mythos 5 appears only on Amazon Bedrock. Both Bedrock platforms name a pair of Claude Mythos models, but the pairs differ: Claude Mythos 5.1 and 5 on Amazon Bedrock, Claude Mythos 5.2 and 5.1 on Amazon Bedrock (bedrock-runtime). Amazon Bedrock in turn omits Claude Fable 5.2. Its list consists of Claude Mythos 5 plus the seven models that both Bedrock platforms share: Claude Fable 5.1, Claude Fable 5, Claude Mythos 5.1, Claude Opus 5.5, Claude Opus 5, Claude Sonnet 5.5 and Claude Haiku 5.5.

Of your three models, only Claude Haiku 5.5 is on all the AWS lists.